An admin who finds that SCIM-provisioned users in Claude Enterprise landed on the highest-available seat tier is likely seeing the default that applies when no group mapping exists. These users are not placed on seats by hand; assignment is automatic. To control which seat each user receives, the identity team configures group mappings between identity provider groups and the Claude Enterprise organization.